**Nobody saved the file from the Connect storage dialog. Can I write the policies from memory?**

*The engineer who made our IAM roles with custom tooling has left, and the roles were removed last night. Amazon S3 bucket, Enterprise Frontier Safeguards (EFS) customer-owned storage.*

Don't guess at them. Contact your Anthropic account team, which is the route when that file wasn't kept. The roles that give Anthropic access have to be restored exactly as they were.

Should the file turn up, the repair is in your hands: create the roles again with the same names, using the trust policies and permissions that the **Connect storage** file contains. This method applies to roles built with your own tooling. CloudFormation and Terraform setups have different steps. EFS is in beta.